The connector neutrality rule (`shared/connector-neutrality.md`) of Anthropic's small-business plugin includes a list of words to avoid between connectors of the same category, such as two CRMs or two ledgers. The list has ten entries: default, primary, takes precedence, fallback (as a vendor label), alternate, alternative, lesser, backup path, the one most owners use, and preferred.